Priya's travel-booking agent runs on the Claude API. Partway through each trip it searches a huge fare listing just to find the cheapest route, then never looks at the listing again. She is deciding how to keep that listing from bloating the conversation.

Two server-side options exist. Context editing (`clear_tool_uses_20250919`, beta `context-management-2025-06-27`) drops stale tool results. Compaction (`compact_20260112`, which also uses beta `compact-2026-01-12`) summarizes older turns. Both assume the work is one continuous thread whose earlier steps might still be needed.

Her fare search is different: it is self-contained, and only the result matters. She can spin it off as a subagent, a nested messages loop with its own context that makes the tool calls and returns a single line. That subagent starts from a fresh prefix and shares no cache with the parent.